`plant_setup.py find` is the first command run by any Claude for Manufacturing skill that reads the plant profile or a rate, according to the plugin's `shared/replies.md`:

```
python3 -I <this skill's folder>/../../shared/scripts/plant_setup.py find
```

It is run from the task's own folder, never from inside the plugin's folder, which the script refuses. The skill then carries out the command's `setup_page_first` step before anything else. That step lists the user's artifacts and brings the private memory pages into the task. Only afterwards does the skill read the profile at `profile_path` and any rate at `rates_path`.